The beta value `managed-agents-2026-04-01`, sent in the `anthropic-beta` header next to `anthropic-version: 2026-10-21`, appears in the example requests that modify a work item's metadata through the Claude API. Those two headers are marked optional, and so is a third one, `anthropic-workspace-id`. The requests that carry them go to Update Work Item, the beta endpoint at `POST /v1/environments/{environment_id}/work/{work_id}`.